Rising Academies described three future innovations for its Claude-based education tools in Anthropic's customer case study. Voice interfaces were planned to eliminate reading constraints. Support for indigenous languages was a second plan. The third was visual classroom analysis, meaning the uploading of photos of classroom activity. Product Manager Owen Henkel explained, "The teacher could speak in their native language but receive answers in English."